Open questions, in the `discover-brand` skill of Tribe AI's Brand Voice plugin, arise when the discovery agent encounters ambiguity it cannot resolve while searching for brand materials. The skill lists three kinds. Documents may conflict, as with a 2023 style guide versus a 2024 brand update. Critical sections may be missing, for instance when no social media guidelines are found. Terminology may also be inconsistent across platforms.